Anthropic released the Admin API on November 21, 2024. Its purpose on Claude Platform is organizational management: it lets users manage their organization's resources programmatically, meaning through code. That role differs from the role of the Messages API, which is used for sending messages to Claude. The Admin API addresses the organization itself.